**Q: My webhook endpoint received a "terminated" message from an MCP server. I figured my regular refresh would simply renew the subscription. Won't it?**

It won't renew the old one. In webhook mode of the MCP Events extension (SEP-3415, created 2026-10-05), the server POSTs a signed envelope like this to your callback URL when it ends a subscription:

```json
{"type":"terminated","error":{"code":-32024,"message":"Forbidden","data":{"reason":"Access revoked"}}}
```

After that envelope the subscription no longer exists. A refresh is an `events/subscribe` call, so a later refresh counts as a fresh subscribe. If the cause of termination still applies, for example because the access was revoked and remains revoked, that call returns `Forbidden`.